**The exchange from my AKS cluster returned `expires_in` and a token starting `sk-ant-oat01-`. Am I done, and what unit is that number in?**

If the status was `200`, those are the signs of a working setup. With Entra Workload Identity on Azure Kubernetes Service (AKS), a successful exchange of the Microsoft Entra token at Anthropic's `POST /v1/oauth/token` returns a `200` whose `access_token` starts with `sk-ant-oat01-`. The `expires_in` value is in seconds.

Verification means running the token-exchange code from inside a labeled pod. There the pod sends its Kubernetes-projected token (the file at `AZURE_FEDERATED_TOKEN_FILE`) to Entra, then trades the resulting Entra token for the Anthropic access token used to call the Claude API. A rejected exchange instead returns a `401` `authentication_error` with the message `Authentication failed`.